`created_at` is the project's creation timestamp in a row returned by Get Chat Project Usage, the beta Claude API endpoint `GET /v1/organizations/analytics/apps/chat/projects` for Claude Enterprise organizations with a `read:analytics` API key. The value is a string in RFC 3339 format, a standard way of writing a date and time:

```json
"created_at": "2019-12-27T18:11:19.117Z"
```

The field is null if the project was deleted before attribution was recorded.